**Q: I'm porting the Claude Cookbook's Deepgram transcription example into a script. Which classes does it import from the Deepgram SDK, and how is the client built?**

The Claude Cookbook's Deepgram notebook, published April 10, 2024, imports three names from Deepgram's Python SDK (installed as `deepgram-sdk`) and builds the client by passing in the API key:

```python
from deepgram import DeepgramClient, FileSource, PrerecordedOptions

DG_KEY = "your Deepgram API key"
deepgram = DeepgramClient(DG_KEY)
```

`DeepgramClient` creates the client object, here named `deepgram`, that makes the transcription call. `FileSource` is the type annotation for the payload holding the audio bytes, and `PrerecordedOptions` configures the transcription. `DG_KEY` is your personal Deepgram API key. This client handles the speech-to-text stage; a separate `anthropic.Anthropic` client later sends the transcript to Claude for interview questions.